Ctrl+O toggles detail in the terminal view of `ant beta:sessions connect`, the `ant` CLI command that follows a Claude Managed Agents session. Detail means tool inputs and results, token usage, and status events. Passing `--verbose` or `-v` starts the view with detail already expanded. PgUp and PgDn scroll the transcript; scrolling up pauses live following, and End resumes it.

```sh
ant beta:sessions connect sesn_011CZkZAtmR3yMPDzynEDxu7 --verbose
```